**In the code-migration-kit-with-claude-code toml run, why did the audit insist on such a wide type for `t` in the encoder.py:260 row?**

It comes down to how the TypeScript compiler, `tsc`, treats a dead branch in strict mode. Skeptic round 1 of the inventory audit, done during the kit's migration of toml 0.10.2 from Python to TypeScript, found that the variable `t` must be declared with this type:

```ts
Array<string|number|(string|number)[]>
```

That is an array whose elements can be strings, numbers, or nested arrays of strings and numbers. According to the audit notes, without this declaration the dead branch narrows to `never` under strict `tsc`. The finding is recorded in `examples/run1-toml/audit-notes.md` in Anthropic's repository.